**Q: Want Claude Tag to call models in our Google Cloud project. Is `roles/aiplatform.user` OK? I've already made sure it doesn't have actAs.**

Skip that role. **Agent Platform User** (`roles/aiplatform.user`) includes `aiplatform.customJobs.create`, which lets Claude run a custom training job even when `iam.serviceAccounts.actAs` is absent, so removing `actAs` doesn't close the gap. The role also carries other permissions that run code. Code that Claude runs as a service account could obtain a Google credential that works outside Claude.

For model calls through a Claude Tag Google Cloud identity connection, create a custom role containing `aiplatform.endpoints.predict` and grant that instead. This holds in both forms of the connection: roles granted directly to the federated identity, or roles granted to a service account Claude acts as.